**`scope.type` when setting a spend limit with the Claude Enterprise Admin API**

The `scope.type` field in the body of `POST /v1/organizations/spend_limits` states the level at which a spend limit is written, and the endpoint accepts only `"user"`. Sending any other type returns a 400 error with the message "scope.type: not yet supported". Defaults for seat tiers, groups, and the whole organization are configured in claude.ai settings, not through this endpoint. The Claude Enterprise Admin API is in public beta for organizations on Enterprise plans with usage credits enabled.